**Q: Which attributes of `anthropic_service_account` can I read but not set?**

There are seven read-only attributes on this Anthropic Terraform provider resource, all of type String. `id` is the tagged ID of the service account. Three attributes record timing: `created_at` says when the service account was created, `updated_at` says when it was last updated, and `archived_at`, if set, means the service account is archived.

The other three record who acted. `created_by_actor_id`, `updated_by_actor_id` and `archived_by_actor_id` hold the tagged ID of the actor that created, last updated or archived the service account. None of the seven goes in your configuration as an argument. The arguments you do set are `name`, `deletion_protection`, `description` and `organization_role`.